**Which server setups rule out risk detection?**

*Planning a self-hosted Claude Managed Agents deployment with our own authorization service. Anything that blocks the feature?*

Yes, that choice does: risk detection isn't available when you use your own authorization service. Two server configurations also exclude it:

- a server set up for several tenants
- a server set to reject calls with no workspace

The documentation in your release's archive describes those two settings.

A further case is easy to misread. With `inference.provider` set to `gateway`, the **Risk detection** page does appear, but each check fails immediately, so seeing the page doesn't prove that the feature works. The supported inference providers are the Claude API, Amazon Bedrock, Claude Models on Google Cloud (Google managed), and Microsoft Foundry.